**Why a clean test on the current model may not be enough**

Thinking blocks from Claude Fable 5.1 and Claude Opus 5.5 don't treat a changing MCP server tool list as an edit, while Claude Fable 5.2 blocks do. A team that uses the MCP connector and hasn't pinned a server's tool list therefore needs to test on `claude-fable-5-2` as well as on its present model. For other kinds of mid-conversation edits, testing on Claude Fable 5.1 or Claude Opus 5.5 ahead of the production switch is the step to take. Both runs use the test for prefix check failures.